**How long does Claude keep my monthly recaps?**

A monthly recap (the summary of your Claude usage shown on the Reflect page in Settings) is stored until one of these things happens: you delete it, a chat or session that it used is deleted, or you delete your account. A newly generated recap can also replace or remove the stored one that covers the same months. In some cases, a recap can stay stored for longer than this; Anthropic's data retention practices in its privacy center give more detail. To delete recaps yourself, select "Delete stored reflections" at the bottom of the Reflect page.